`resumed` and `prewarm` are two `CLAUDE_RUNNER_SPAWN_REASON` values that require no action from the operator of a Claude Code self-hosted environment. `resumed` means a paused session needs a runner again, for example because its runner released it under `--release-idle-session-min` and a new message arrived later. `prewarm` identifies a pre-warming request, which has no session yet. The `spawn-runner` hook receives the variable when the orchestrator runs Claude Code v2.1.318 or later. Self-hosted environments are in public beta on Team and Enterprise plans.